`mid-conversation-system-clear-at-2026-08-21` turns on turn-scoped system messages, the system messages that carry `clear_at`. The feature has beta status on the Claude API, Claude Platform on AWS, Amazon Bedrock, Vertex AI and Microsoft Foundry. On Amazon Bedrock and Vertex AI, the value must be passed as a beta. Supported models match those for mid-conversation system messages, such as Claude Opus 5.6, Sonnet 5.6 and Haiku 5.5, and Claude Sonnet 5 is not among them.